Does reopening a dropped Claude Managed Agents (beta) stream catch the client up on the text fragments sent in the meantime? It does not, and reading a session thread's stream instead of the session-level one changes nothing. Those fragments are addressed to one opted-in connection during the time it is open, and the server does not send them again to a new connection. They are the feature's event deltas, which are never replayed.